**Changing view-only instructions in an SSH or WSL session**

Suppose you run Claude Code over SSH or in WSL through the Code tab of Claude Desktop, and you can read the session's instructions or memory but can't edit them. The fix is to ask Claude to change whichever one is view-only. Reading both is possible whenever the session details panel, the set of cards next to the chat, lists them on its **Environment** card as **Instructions** and **Memory**.